To see which Claude conversations are running or already took place for the folder currently open in VS Code, click the Claude icon in the Activity Bar. That brings up the Claude Code extension's sessions list. When you are looking for one earlier conversation, the **Session history** button is the control for finding it. Reading a conversation happens elsewhere, in an editor tab or a sidebar, and that area is called the chat panel.